The Data retention page of the Claude Console (platform.claude.com/data-controls/retention) is the starting point for connecting a platform's bucket for Enterprise Frontier Safeguards (EFS). An admin selects **Organization** at the top, finds **Storage destinations**, and follows **Connect storage** alongside the company's cloud team. Some of the customer-owned storage setup is done in the company's own cloud account, and that remains true when the Admin API is used in place of the Console.